The Team plan's pooled monthly API credit for the Claude Platform follows the seat count. Each time credits are deposited, the pool is worked out from the seats on the plan at that moment, at $20 per Standard seat and $100 per Premium seat, up to $500 a month. A team with three Standard seats and two Premium seats receives $260 a month. If it adds one more Premium seat, the next cycle's credit becomes $360.